A pottery studio's class-scheduling bot, written in Go, shows staff a dropdown with friendly labels such as "Fast helper". After a refactor, the label itself gets sent to Claude in Microsoft Foundry, and the response is `Invalid model parameter`.

Foundry expects that field to hold a deployment name, meaning the name under which a Claude model was deployed. The fix has two parts:

* Set `Model` to the deployment name. Go and C# capitalize the field, while other languages use `model`. For Claude Haiku 5.5 with the default name, the value is `claude-haiku-5-5`; a custom-named deployment uses its custom name.
* Open the Foundry portal and check that the deployment exists and is configured correctly.

The bot can keep its friendly labels as long as it translates each one into a real deployment name before sending the request.